**Custom transport never gets called**

*Anthropic Python SDK. I give `DefaultHttpxClient` a `transport` and a `proxy`. I assumed they'd be chained, but requests skip my transport entirely. Bug?*

That is the expected behavior. `DefaultHttpxClient` is the HTTP client class you pass to `Anthropic` as `http_client`, and when it receives both `proxy` and `transport`, the proxy wins: requests travel through the proxy and the transport is not used. The two settings are not chained together.

So decide which of the two this client needs. If your requests must go through your transport, don't pass `proxy` alongside it. If the proxy is what matters, the `transport` argument does nothing for those requests and you can remove it.